The Agentic AI Foundation is a foundation under the Linux Foundation. It is the home of the Model Context Protocol and also of Agent Skills, the open standard that gives agents specialized knowledge and workflows. Anthropic announced on Oct 22, 2026 that it had donated Agent Skills to the foundation, describing it as "the same home as the Model Context Protocol."